**The `/slack_channels` endpoints of the Claude Tag API**

The `/slack_channels` paths manage Slack channels for Claude in the Claude Tag API, which is in beta for organizations on a Claude Enterprise plan. Each path follows `https://api.anthropic.com/v1/organizations/claude_tag`.

| Request | Effect |
| :- | :- |
| `GET /slack_channels` | Lists a workspace's channels, or finds one |
| `POST /slack_channels` | Sets up a channel |
| `GET /slack_channels/{id}` | Reads a channel's settings |
| `POST /slack_channels/{id}` | Changes a channel's settings |
| `DELETE /slack_channels/{id}` | Removes a channel; this can't be undone |